Skills and memory are both supported in Claude Managed Agents. Skills have a model for how they are packaged and how they are loaded. Memory is a resource with a defined shape, its own scoping and its own lifecycle. For existing integrations, migration paths lead from earlier APIs and preview shapes to GA (generally available) managed agents.